Last week a paralegal finished a review grid for an acquisition, and now more contracts have landed in the data room. She does not want to define the columns all over again.

The `/corporate-legal:tabular-review` command, from the `corporate-legal` plugin in Anthropic's `anthropics/claude-for-legal` repository, accepts `--schema <path>` for this case. A schema is the file that defines the table's columns, and the flag makes the skill use an existing one instead of building a new one, which suits re-runs and incremental additions:

```
/corporate-legal:tabular-review --schema .review-schema.yaml --docs ./vdr/02-Contracts/
```

Someone with no schema yet can start from a template kept in the skill's `references/` folder by passing `--template <name>`. The one template currently offered is `ma-diligence`:

```
/corporate-legal:tabular-review --template ma-diligence
```